# Design note: a fixed MCP server set with `managed-mcp.json`

**Goal.** Every developer running Claude Code gets the same Model Context Protocol (MCP) servers, and servers they configure in Claude Code themselves don't load.

**Mechanism.** The file `managed-mcp.json` defines a fixed server set and takes exclusive control. It sits in a system path: `/Library/Application Support/ClaudeCode/`, `/etc/claude-code/`, or `C:\Program Files\ClaudeCode\`. Deployment goes through MDM, GPO, fleet management, or any process that has administrator privileges. Server-managed settings cannot supply this file.

**Visible effects.** Once the file is present, `claude mcp add` stops working and reports `Cannot add MCP server: enterprise MCP configuration is active and has exclusive control over MCP servers`. Anyone with a terminal session open at the moment it takes effect sees a notice that opens with `Your organization now manages MCP servers on this computer`.

**Exception for Claude in Chrome.** A user who could otherwise run Claude in Chrome and starts `claude --chrome` finds that Claude Code exits at startup with this message:

```
Claude in Chrome is blocked by your organization's managed MCP configuration (managed-mcp.json). An administrator can allow it with allowClaudeInChromeWithManagedMcp in device policy.
```

The `allowClaudeInChromeWithManagedMcp` setting permits the built-in Claude in Chrome server to run next to the fixed set. It counts only in managed settings on the device, meaning an MDM profile, the HKLM registry, or `managed-settings.json`. Placing it in server-managed settings or in a user-writable source achieves nothing.

**Exception for claude.ai connectors.** To keep the claude.ai connectors that Claude Code fetches itself, set `allowAllClaudeAiMcps`, which loads them alongside `managed-mcp.json`. It takes effect from managed settings sources only. One limit remains: if the host running a cloud session has a `managed-mcp.json`, that session's connectors are still suppressed.